Ledger access can be read-only or read-write, and the choice is made separately for each client that a firm authorizes and connects. With that decided, staff work from the AI tool their team uses, then look over the results and whatever items call for their judgment. This is the workflow given in the Claude marketplace listing for Meridian Connector for Xero.